Project sharing in Claude is available on Team and Enterprise plans. An HR lead can share a project with People partners so that everyone works from the same handbook and the same rules. A person's chats in the project are not visible to other members unless that person shares them. The project's files are different, since members can open them. For that reason, pay, health, and performance details about a person should be left out of the files.